Tomasz, a touring sound engineer, searches the Play Store for "Claude by Anthropic" during a long bus ride, and the app is nowhere in the results. His colleague found it without trouble last month, so he wonders what is different in his case.

When Claude for Android, Anthropic's Claude app for Android devices, can't be found in the Play Store, there are three possible explanations:

- The person may be located in an unsupported region.
- The device may be unsupported.
- The Android version may be unsupported. The app supports Android 8.0 Oreo and above, so anything older falls outside that range.

Tomasz can compare his phone's Android version against 8.0 Oreo and check whether the country he is in is a supported region. If both are fine, the device itself may be the cause.